Yellow, labelled At Risk, is the middle status in the Green/Yellow/Red framework used by the stakeholder-update skill in Anthropic's product-management plugin. It applies when progress is slower than planned or a risk has materialized. Mitigation is underway, but its outcome is uncertain, and commitments may be missed without intervention or a scope adjustment. The skill advises using Yellow proactively: "the earlier you flag risk, the more options you have."